Two checks come before adopting a highly capable Claude model. If code already exists, look up the target model's breaking changes in the migration guides. If the organization has a zero data retention (ZDR) arrangement, review that model's data retention requirements ahead of use. These checks apply to the three models suited to a capability-first start, each with adaptive thinking always on: Claude Opus 5.6, Claude Fable 5.2, and Claude Mythos 5.2, the last of which is limited to organizations verified through Anthropic's verification programs.